**Q: I installed the Zoom plugin from anthropics/knowledge-work-plugins. Is there one place that lists every integration scenario it has a guide for?**

Yes. Open the `zoom-general` skill at `partner-built/zoom-plugin/skills/general/SKILL.md`, the plugin's cross-product reference, and look for the heading "Complete Use-Case Index". It is a list of links to guides kept in the skill's `use-cases/` folder, and each link carries a one-line description of the Zoom integration task that the guide covers. A typical entry looks like this:

```markdown
- [Meeting Bots](use-cases/meeting-bots.md): build bots for meeting join, capture, and real-time analysis.
```

Read the descriptions to find the task that matches your project, then follow the link to the guide itself.